Reading and analyzing records in a Zite workspace through Claude falls to four of the 19 tools in the Zite plugin. Querying maps to `query_records`, counting to `count_records`, getting one record to `get_record`, and aggregation to `aggregate_records`. These stand apart from the plugin's tools for writing records, such as `create_record`, `update_record` and `delete_record`.